`MessageType` is the constant object at the start of the message protocol example in the Zoom plugin's zoom-apps-sdk skill, which recommends a consistent message format between a Zoom App's instances. It defines four types. A `send(type, data = {})` helper posts each message with a timestamp, and one `onMessage` handler uses a `switch` on the type to route what arrives.

```javascript
const MessageType = {
  REQUEST_SETTINGS: 'request-settings',
  SETTINGS: 'settings',
  STATE_UPDATE: 'state-update',
  ACTION: 'action'
};

async function send(type, data = {}) {
  await zoomSdk.postMessage({
    payload: JSON.stringify({ type, data, timestamp: Date.now() })
  });
}
```